**Why the ALB's own DNS name doesn't serve as the Claude apps gateway hostname**

An internal Application Load Balancer (ALB) has a `*.elb.amazonaws.com` name that resolves to private addresses, yet that name cannot carry your ACM certificate. Developers connecting Claude Code to Claude apps gateway on AWS therefore need a privately resolvable hostname of your own. The worked ECS Fargate example creates an alias in a Route 53 private hosted zone, pointing the gateway's internal DNS name at the ALB. That hostname then goes into the `listen.public_url` key of `gateway.yaml`, as in `public_url: https://claude-gateway.internal.example.com`.